An operations specialist is asked to check a household review before an advisor acts on it. Experience tells him that account totals sometimes fail to match and that some prices are older than others, and he wants to know whether anything like that affects these numbers.

In Claude for Financial Advisors, Anthropic's plugin of workflows for Claude Cowork, the portfolio-rebalance-review skill's drift-analysis template reserves the last of its six flags for this. The item is called "Open data-quality items", and it lists three kinds of concern: valuation, timing and reconciliation. The test for inclusion is whether a reviewer should know about the concern before relying on the numbers.

When there are no such concerns, the item reads "none identified". The specialist can also check the template's Data Note, which states each system's as-of date and how the household total reconciles.